**I'm new to memory stores in the Claude API. When I redact a version, do I just get an empty "OK" back, or is there something to parse?**

There is an object to parse. The beta Redact a Memory Version endpoint (`POST /v1/memory_stores/{memory_store_id}/memory_versions/{memory_version_id}/redact`) returns a `BetaManagedAgentsMemoryVersion` object. That object represents one entry in a memory's history: it records a single change to the memory and who made that change.

In the JSON, its `type` is `"memory_version"`. It carries `memory_id` and `memory_store_id`, plus fields such as `operation`, `created_at` and `created_by`. The field `redacted_at` is the one that shows whether the version has been redacted.